Devon tests each setup of his warranty-claims bot once and jots the score in a chat thread. A setup that looked fine on Monday fails on Tuesday with nothing changed.

Agent loops on the Claude API are nondeterministic, so comparisons need repeated trials and a consistent record. The Claude Cookbook notebook "Cost Optimization on the Claude API" (August 9, 2026, Python) labels each configuration by model, effort level and prompt caching, and ran two trials for every cached configuration. Each trial row records passes, request count, cost per task, cost per 10,000 tasks, and which test cases were missed:

```
haiku · cached   1   7/10   30   $0.0200   $200   CLM-003, CLM-004, CLM-009
```

The second Haiku trial, with identical settings, scored 4/10. Devon can copy this table layout. For a production workload he should run enough trials that adjacent configurations stop trading places between runs.